Gap detection, in the `claim-chart` skill of Anthropic's claude-for-legal litigation-legal plugin, is the step that follows evidence mapping in a civil element chart. It produces a gap list of the elements that have thin or no evidence. The skill calls this "the killer output" and says it is the point of the chart. It also cautions that gap detection is not a conclusion about the merits and describes it as "a map of where the case is light."